**`SearchResultBlockParam` in a user message (Python SDK)**

`SearchResultBlockParam`, imported from `anthropic.types`, builds a `search_result` block: text with a `source` and `title` that Claude can cite. `TextBlockParam` builds both the result's inner text and the question. For top-level use in the Claude Messages API, the results and the question share one user message's `content` list, and the request defines no tools.

```python
from anthropic import Anthropic
from anthropic.types import TextBlockParam, SearchResultBlockParam

client = Anthropic()

response = client.messages.create(
    model="claude-opus-5-6",
    max_tokens=1024,
    messages=[
        {
            "role": "user",
            "content": [
                SearchResultBlockParam(
                    type="search_result",
                    source="https://docs.company.com/api-reference",
                    title="API Reference - Authentication",
                    content=[
                        TextBlockParam(
                            type="text",
                            text="All API requests must include an API key in the Authorization header.",
                        )
                    ],
                    citations={"enabled": True},
                ),
                TextBlockParam(
                    type="text",
                    text="How do I authenticate API requests?",
                ),
            ],
        }
    ],
)

print(response)
```